# Which file wins when settings conflict (Python Agent SDK)

Suppose the same setting appears in both `~/.claude/settings.json` and `.claude/settings.json`, and the Python Agent SDK loads both files. For most settings the project file's value is used, because user settings rank lowest. If `.claude/settings.local.json` is loaded as well and sets that value, it outranks the other two. This ranking of local over project over user is the SDK's settings precedence, and it holds for most settings, not every one.